An Owner of a Team or Enterprise organization controls whether computer use is available to that organization in the Claude Code CLI. Computer use, in public beta on these two plans, lets Claude open apps, click, type and see the screen on macOS. Until an Owner turns it on, the built-in `computer-use` server doesn't appear in the `/mcp` list.